**Handover memo: the worker fleet after the move to our self-hosted Claude Managed Agents server**

You're inheriting the same workers that ran session tools for Anthropic's hosted Managed Agents service. We kept them, because a self-hosted server accepts them once three jobs are done. Repeat these jobs for any fleet you move later.

**1. Repoint the poller.** The process that polls for work gets the three `export` values that the admin CLI printed when we ran `cma-server-admin bootstrap`. They are `ANTHROPIC_BASE_URL`, `ANTHROPIC_ENVIRONMENT_ID`, and `ANTHROPIC_ENVIRONMENT_KEY`.

**2. Start the poller with its shell settings.** It launches with `histchars=` left empty, `HISTFILE=/dev/null`, and `INPUTRC` naming a file with this content:

```text
$include /etc/inputrc
set disable-completion on
```

These are the settings from the local experiment, the single-process `ant beta:worker poll` setup. They make the shell behind the `bash` tool run each command as the agent wrote it.

**3. Apply the production rules and check the images.** Only a local experiment may run every session's tools in one process. Our spawn script starts a separate container per session, and each container runs `ant beta:worker run` with the work item's secret, which is valid for that session alone. The environment key never goes in. We also checked every session image against the custom-image requirements for packages, shell settings, and wrapper scripts.

One standing duty applies if a container runs an SDK worker: build it on the latest SDK version. That version's worker holds a tool call that needs approval until the approval comes, and it never executes a call that a policy denies. A worker built on an earlier version runs each call on arrival, so an old pinned dependency skips both checks.